Thirteen tools appear on one expert network plugin's page in the Claude marketplace. Three begin with "Search": Search Experts, Search Library and Search My Calls. Three begin with "My": My Calls, My Projects and My Account. Two are downloads, namely Download Call Transcript and Download Library Transcript. The remaining five are Get Call Transcript, Library Transcript, Library Event Details, Expert Profile and RSVP to Event. This set of 13 belongs to the GLG plugin for Claude.